The goal decides which Anthropic product to pick. Wanting an improved chat experience with Claude on the web, desktop, or mobile points to a paid Claude plan. Wanting to build an application or integration on Claude models points to the Claude Console, which is where a developer gets API keys. Anyone with both goals signs up for a paid plan and sets up Console access separately.